**`/pipeline-review` in Claude Cowork: what does it do?**

It analyzes the health of your pipeline. `/pipeline-review` is a skill that ships with the Sales plugin for Claude Cowork, and it does three jobs: it prioritizes deals, flags risks, and gives you a weekly action plan. It is one of the plugin's account-health skills, built to score a book of business, so it also serves as a starting point for a renewal risk audit. You can adjust it to your team's practices by asking Cowork to edit the `/pipeline-review` skill with your feedback. If your admin manages plugins, you need the Sales plugin made available first.